**My plan for a paused agent's session: archive it now so nothing reruns, grab the files tomorrow. Any problem with that order on self-hosted Claude Managed Agents?**

The files may be gone by tomorrow. An archived session can lose `/workspace` at the stack's next check, which can come at once, and archiving can't be undone. The safe order is:

1. Follow all the steps for stopping the sandbox.
2. Copy the files.
3. Archive the session.

Check who set the pause as well. With the built-in roles, only an administrator can archive the session during an administrator's pause, and a pause sent with the server API key counts as one.